**Where the 400-causing settings for `claude-opus-5-6` are documented**

Imagine an engineer auditing a coding agent before pointing it at Claude Opus 5.6. The agent sometimes prefills replies, sets sampling parameters, and forces tool use, and the engineer wants to know whether any of that will produce 400 errors on the new model. Anthropic collects this information in the Claude Opus 5.6 migration guide, the guide for moving code over from earlier models. The heading to look for there is "Request requirements".